An in-house lawyer at a software company worries that an AI-drafted comparison of a new state law with company practice could rest on rules that have since changed.

The reg-gap-analysis skill in the privacy-legal plugin (Anthropic's claude-for-legal repository) addresses this with instructions that apply before any drafting. For each category of regulation that is relevant, it tells Claude to research the currently operative requirements, cite primary sources and verify that they are current.

The skill gives two reasons for checking currency. New state laws come online each legislative session, and regulators issue interpretive guidance that shifts what "compliance" means for a given control. A requirement can therefore move even when the statute looks familiar.

Where Claude has not confirmed a rule, the instruction is to flag the uncertainty for attorney verification rather than assert it. The lawyer can then see which points still need checking.